**Q: where does the hook config go for a Claude Code subagent? yaml example pls**

It goes in the subagent's YAML frontmatter, under a `hooks` key beside `name`, `description` and `tools`. This is the frontmatter of the example `db-reader` subagent, with a `PreToolUse` hook that runs a script before Bash calls:

```yaml
---
name: db-reader
description: Execute read-only database queries. Use when analyzing data or generating reports.
tools: Bash
hooks:
  PreToolUse:
    - matcher: "Bash"
      hooks:
        - type: command
          command: "./scripts/validate-readonly-query.sh"
---
```

`matcher: "Bash"` selects the tool, and the nested `hooks` list holds the command to run. The subagent's system prompt follows the closing `---`. The script in this example blocks only common SQL write keywords and lets other writes pass, so pair the subagent with a read-only database user.